**Q: New to Claude Desktop on third-party (3P) here. I wrote a long block under "Instructions for Claude" and picked a profile picture. Which files on my computer hold those?**

Both are under `local-agent-mode-sessions/` in the app's application-data directory, the `Claude-3p` folder. Your instructions are in `local-agent-mode-sessions/.../cowork_account_settings.json`, which stores the user-level preferences you set in the app: locale, the memory toggle, and the text entered under **Instructions for Claude**, among others. In Claude Desktop 20.3155.0 or later, that same file also records the name that you want Claude to call you.

The picture has its own file. In Claude Desktop 20.3155.0 or later, `local-agent-mode-sessions/.../cowork_profile_photos.json` holds the profile photo that you chose under **Settings > Account**.